An MCP client using webhook delivery may want to know that the server is rate-limiting the events it POSTs to the callback URL. The client finds out the next time it refreshes the subscription. The information only makes the throttling visible, and it does not act as backpressure. Under the Model Context Protocol Events extension (SEP-3415, created 2026-10-05), the server conveys it with `deliveryStatus.throttled` and `retryAfterMs`.